**Having the finished entries land in the right folder**

Marek's print shop keeps each month's bookkeeping in its own folder. He wants the corrections from January's bank reconciliation to end up in the January folder without a separate step of moving files around afterward.

Cowork, a workspace in Claude, can write there itself if it has access to the folder. The timing matters: before starting the task, Marek points Cowork to the folder where he wants the final journal entries saved. In Claude Desktop, folder access is granted by selecting **Work in a folder** in the chat bar of a Cowork session.

With that access, Claude can write the reconciliation output directly into the folder. For a task started from Claude Desktop, Claude reaches local files through the app while it is open, so Marek keeps it running until the output is saved.